**Status messages from a working Claude agent**

*Our UI shows whatever the agent says while it works. Does prompting for those updates depend on the model?*

It does for many models. User-facing progress updates are listed as a model-specific difference in Anthropic's prompting guides for Claude Fable 5.2 (which also covers Claude Mythos 5.2), Claude Fable 5.1 (also Claude Mythos 5.1), Claude Sonnet 5.5, Claude Opus 5.5 and Claude Opus 5.

Three more guides have a related entry under different wording:

- Claude Opus 5.6: progress updates
- Claude Sonnet 5.6: progress updates and reports
- Claude Fable 5 (also Claude Mythos 5): long-run progress claims

Open the guide for the exact model behind your UI. Advice that names one model was measured on that model, so test it against your own evaluations before using it elsewhere.